**401 or 403: which one tells me I forgot to send the key?**

*First week with Claude Managed Agents, and I keep mixing these two up.*

A forgotten key produces 401. On Managed Agents endpoints (beta), HTTP 401 comes with the error type `authentication_error` and means the API key is invalid or missing. Check that you're sending a valid key, either in the `x-api-key` header or as `Authorization: Bearer <key>`.

HTTP 403 is a different problem. Its error type is `permission_error`, and it means the API key doesn't have permission for the operation you attempted. The question there is what the key is allowed to do. Both names appear in the inner `error.type` field of the JSON error body, so your handler can log them and branch on them.